**Are the Claude for Small Business partner webinars just prerecorded sales videos?**

They were announced as live sessions with hands-on work. In the Claude for Small Business partner webinar series, Anthropic said 14 technology partners would each host a free, live webinar on their connector, meaning the integration that links the partner's tool to Claude. The series was set to run from late September through November. Each session covers three things: what the connector can do inside Claude, how your data moves between the tool and Claude, and a workflow that attendees run live before the session ends.